# Briefing: what the internal sheet records and what the customer sees

`quote-build`, a skill in Anthropic's claude-for-manufacturing plugin, has two outputs that the geometry estimate contract treats differently: an internal sheet and a customer document. The geometry estimate is the plant's description of how a part would be made, and Gate 3 is the point where the estimator rules on it.

**Recorded on the internal sheet**

- *Unconfirmed models.* An `approval.status` of `draft` blocks rung 3, the model-derived step of the hours ladder, for that line. Should the estimator say in the run that the hours may be used, the sheet names who said so and notes that the model was unconfirmed.
- *STEP files.* An estimate with `origin` equal to `customer_step` proceeds after Gate 3, and the sheet marks the STEP import, or the text read of it, as unverified.
- *Skipped integrity checks.* With `document_integrity.result` at `not_checked`, hours may be derived after Gate 3, and the sheet says the check did not run. A result of `foreign_geometry` is different: the design step failed, `quote-build` blocks, and no hours come from that model.
- *Cheaper ways to make the part.* `cost_down_proposals` belong here and nowhere else.

**Shown on the customer document**

Cost-down proposals never appear inside the customer quote, in any wording. For estimates where `geometry_path` is `A` or `origin` is `built_from_text`, the output is a ROM and not a firm quote. The internal sheet uses the label ROM; the customer reads "budgetary estimate" and is told nothing about how the figure was estimated. It stays a ROM even after a Gate 3 yes or an override.